A museum's digital team wants its old TypeScript kiosk app to send photos of exhibits to Claude on Amazon Bedrock. Elias, the only developer, finds the SDK frozen at 0.7.0 and needs to know the oldest release that could do the job.

In Anthropic's TypeScript Bedrock SDK, `@anthropic-ai/bedrock-sdk`, two releases from the same day matter. Version 0.8.0 added support for image inputs, and version 0.9.0 added the Messages API. Both are dated 2024-03-04. To have both, Elias needs 0.9.0 or later.

If he also wants the `beta.messages.create()` method, the history is less tidy. The changelog lists the addition of that method twice, under version 0.11.0 (2024-10-22) and again under version 0.21.0 (2025-05-09). Choosing 0.21.0 or later puts him past both entries.